Holding `write:members` alone is not enough to move a Claude Enterprise member into the `managed` role; the caller must also have the `write:rbac_groups` scope. Besides `managed`, the only role a Claude Enterprise organization accepts in such a change is `user`. Both limits apply to the `role` body parameter of the Claude API's beta Update User endpoint, called as `POST /v1/organizations/users/{user_id}`.